`contact_center:update:note` is the OAuth scope that the Zoom plugin's granular scopes reference gives for the Zoom Contact Center endpoint "Update a note". It is written without the `:admin` suffix that the other entries in the Notes table carry. In that table, `contact_center:read:note:admin` gets a single note, and `contact_center:read:list_notes:admin` serves both "List notes" and "List engagement notes".